A company whose sales records and processes live in Salesforce may want its people to work with them from inside Claude. The product made for that purpose comes from Salesforce itself, which built a plugin that carries the organization's Salesforce data and workflows into Claude. Its name is Salesforce in Claude. The plugin is still in beta, so an organization needs a paid Claude plan and approval through Salesforce's beta sign-up before using it.